In the TypeScript SDK, `client.beta.agents.create` defines a Claude Managed Agents (beta) agent, and its `multiagent` property enables dynamic workflows, programs that run many agents in phases. It needs an SDK release with the `BetaManagedAgentsMultiagent20261001Params` type; upgrade an older one rather than casting. Amazon Bedrock doesn't take this type.

```typescript
const agent = await client.beta.agents.create({
  name: "Contract Reviewer",
  model: "claude-opus-5-6",
  system: "You review contracts. When you're asked to review more than a few contracts, start a workflow run that reads them in parallel and combines the findings. Review one or two contracts yourself, without a run.",
  tools: [{
    type: "agent_toolset_20260401",
    default_config: { permission_policy: { type: "auto" } },
    configs: [{ name: "web_fetch", enabled: false }, { name: "web_search", enabled: false }],
  }],
  multiagent: { type: "multiagent_20261001", workflows: { type: "enabled" } },
});
```